CMEK and zero data retention (ZDR) combine differently depending on the Anthropic product. On Claude Enterprise, an organization can run customer-managed encryption keys (CMEK) and Claude Code ZDR at the same time. On Claude Platform, a single workspace can't have both CMEK and legacy zero data retention (Legacy ZDR). A Claude Platform workspace that uses Enterprise Frontier Safeguards (EFS, in beta), which is ZDR, can take a key, however.